**Q: I built an MCP server a while back and assumed the MCP session would tie related tool calls together. Can I still rely on that so my second tool knows what my first tool made?**

No. Older versions of MCP (Model Context Protocol) put a series of tool calls into one group called an MCP session, but the current version has no MCP sessions. If one of your tools needs something that another tool made, your server has to supply its own way of telling which calls belong together.

The way to do that is a handle: an ID that your server returns when a tool creates a record, such as an event. Claude passes that ID back in later tool calls, and your server uses it to find the record.